**Q: I'm building my first Claude Code plugin and it needs an MCP server. There seem to be several ways to connect one. How do I pick?**

The plugin-dev plugin in the anthropics/claude-plugins-official GitHub repository has a skill called mcp-integration, and its reference file `server-types.md` covers the Model Context Protocol (MCP) server types that Claude Code plugins support. Among its recommendations:

- **stdio** (standard input/output) runs the server as a local child process. It is the best choice for local tools, custom servers and NPM packages.
- **SSE** (Server-Sent Events) connects to a hosted server and is best for cloud services and OAuth authentication.
- **HTTP** (REST API) uses standard HTTP requests and is best for token-based auth and stateless interactions.